# How to Ask the Legal-Clinic Plugin for a Research Roadmap

The `research-start` skill in the legal-clinic plugin of anthropics/claude-for-legal, Anthropic's GitHub repository, suits three situations: you are a law clinic student wondering where to begin researching, you want a research roadmap for an issue, or you need the gaps in your existing research identified.

**1. Run the command with your legal issue as the argument.**

```
/legal-clinic:research-start "habitability defense to nonpayment eviction in [State]"
```

**2. Let Claude load the clinic's context.** The skill directs Claude to take the clinic's jurisdiction (state) and practice areas from this file:

```
~/.claude/plugins/config/claude-for-legal/legal-clinic/CLAUDE.md
```

**3. Check what it says about seed documents.** Seed documents are the clinic's own files, uploaded by the supervising attorney. When none of them fits your issue, Claude is instructed not to fabricate a match and to tell you plainly: "No clinic seed documents match this issue — proceeding straight to primary sources".

**4. Make the question specific.** "Eviction defenses" is too loose. The skill's model of a well-framed question is a habitability defense to nonpayment eviction in a given state, asking specifically whether a broken heater qualifies and whether the tenant had to give written notice. When your request is too broad, Claude is to narrow it with you, along the lines of: "That's three research questions. Let's take them one at a time. Which first?"

**5. Upload any research you already have.** After framing the issue and building the roadmap, Claude is told to synthesize your uploaded work and point out its gaps.

**6. Read the header before the content.** The output arrives under a prominent "leads not authorities" header, because each item in it is a starting point that you verify.